A cloud procurement specialist bought Claude for her company through AWS Marketplace. A colleague urges her to prepay a balance before the team starts, warning that access will stop otherwise. That advice describes self-serve Claude Enterprise credits and doesn't fit her purchase. A Claude Enterprise plan bought through AWS Marketplace is billed like a sales-assisted plan. The organization is billed monthly in arrears, which means after the usage has happened, based on what it consumed, and it doesn't purchase credits upfront. The difference from an ordinary sales-assisted plan is the payment route: she pays through AWS. For planning, she should expect a usage charge each month that follows the team's consumption, and she should tell accounts payable that the payment runs through AWS.